The math-proof `siege` skill puts proved partial results in the body of `proof.md` when the goal was not settled, and it gives a reason. In the skill's words, "a referee judges it by the reductions and partial results it actually establishes, so these are the document, not side notes". The reason is part of the `{PARTIALS}` text that the DRAFT BRIEF adds for the judge in the FULL tail once R ≥ ESC_ROUND.